**Skills in Claude**

Skills in Claude are saved instructions for work that is done the same way every time. A skill can also hold a tone or a format that the user wants on demand. Skills are among the options in Claude's + menu. On most paid plans, a user can also record themselves doing a task once in the Claude desktop app and keep that as a skill.